Each attempt in the Claude Cookbook evaluator-optimizer loop (Python, December 2024) is recorded twice, for two different readers. The generator needs its earlier results when it tries again, and those go into the list named `memory`. The caller receives a per-attempt history of reasoning and output together with the final answer, and that history is the list named `chain_of_thought`, whose entries have the form `{"thoughts": thoughts, "result": result}`.

```python
memory.append(result)
chain_of_thought.append({"thoughts": thoughts, "result": result})
```

```python
if evaluation == "PASS":
    return result, chain_of_thought
```